# The Corporate Counsel Plugin: scope and division of labor

The Corporate Counsel Plugin, identified as `corporate-legal` in Anthropic's claude-for-legal GitHub repository, is a set of workflows for in-house corporate counsel. It covers four practice areas, each organized as a module: M&A deals, board and corporate secretary work, public company governance, and entity management. A lawyer does not take on all four by default, because users activate only the modules that apply to their role. One module is incomplete: the plugin's README lists no skills for the Public Company module and says, "Public Company skills coming in next release."

The plugin's README draws a firm line between the software's work and the lawyer's: "Every output is a draft for attorney review — cited, flagged, and gated — not a legal conclusion." The plugin reads the documents, applies the user's playbook, finds the issues and drafts the memo. Reviewing, verifying and deciding remain with a lawyer.

Three guardrails, as the README describes them, support that arrangement. The first concerns citations, which are tagged by source so that the reviewing lawyer can tell which ones came from a research tool and which ones still need checking. The second concerns privilege markers, which the plugin applies conservatively so that nothing waives by accident. The third concerns consequential actions, namely filing, sending and executing. These are gated, meaning that they do not go ahead without explicit confirmation.